"Field monitor" names the Claude Managed Agents quickstart that follows a topic in a fast-moving technical field and writes a weekly what-changed brief about it. Its lowercase, hyphenated form, `field-monitor`, serves in two places. It is the quickstart's console key, and it is the value of `metadata.template` in the frontmatter of the agent's `agent.md`:

```yaml
metadata:
  template: field-monitor
```